# Support Thread: "My Restored Go Request Ignores My Change"

**Developer:** I keep Claude API requests as JSON and reload them with the Anthropic Go SDK. My new limit never reaches the API.

```go
var params anthropic.MessageNewParams
if err := params.UnmarshalJSON(b); err != nil {
	panic(err)
}
param.SetJSON(b, &params)
params.MaxTokens = 2048
```

**Support:** That is expected. After `param.SetJSON` attaches raw JSON to a `MessageNewParams`, the SDK sends that JSON in place of the struct's body fields, even if you change one. The last line has no effect on the request body.

**Developer:** Could I drop `SetJSON`?

**Support:** Then you accept a lossy round trip. Types with `Param` in the name are designed for outgoing requests only. They marshal correctly, so saving with `json.Marshal` is fine. Unmarshaling and marshaling again, though, can discard keys the struct doesn't define, unknown variants of most unions, and explicit nulls on fields that aren't `param.Opt[T]`, all without an error.

**Developer:** I also reload single `MessageParam` values with the same two calls, and there the raw JSON isn't what gets sent.

**Support:** `MessageParam` and `ToolUnionParam` are themselves unions, values that hold one of several variants. Once `UnmarshalJSON` fills a variant, that variant is sent instead of the raw JSON. Call `SetJSON` alone:

```go
var msg anthropic.MessageParam
param.SetJSON(raw, &msg)
```

**Developer:** Is `param.Override[T](any)` an alternative?

**Support:** It is the more general function, but `param.SetJSON` is preferred for rebuilding from raw JSON, since it needs no written type parameter and states the round-trip intent. It requires SDK v1.20.0 or later and lives in `github.com/anthropics/anthropic-sdk-go/v2/packages/param`.